`/phone/voice_mails/{voicemailId}` is the Zoom Phone API path for a single voicemail, and it accepts three HTTP methods. GET returns the voicemail's details, PATCH updates its read status, and DELETE deletes it. Each method has its own operation ID, as listed in the Phone reference of the Zoom plugin's rest-api skill in anthropics/knowledge-work-plugins.

```
GET    /phone/voice_mails/{voicemailId}   getVoicemailDetails
PATCH  /phone/voice_mails/{voicemailId}   updateVoicemailReadStatus
DELETE /phone/voice_mails/{voicemailId}   deleteVoicemail
```